An e-commerce team writes product descriptions from a Python worker and a Go worker, both without streaming. When Claude declines and the backup request then fails, the Python worker throws immediately, while the Go logs sometimes show one extra request first.

Both behaviors are expected from the beta refusal fallback middleware, which retries refused requests on fallback models. When a non-streaming retry returns an error, the Python, TypeScript, and Java SDKs raise it.

Go and PHP raise the error as well, with one additional step. If the error is a 400 and the retry carried a credit token, they first send that retry once more without the token. That resend is the extra line in the Go logs.

In all five SDKs the failed retry can surface as an error, so each worker needs error handling around its call.